**Ending Enterprise Frontier Safeguards for a customer: traffic and mark**

A platform that serves its own customers through the Claude API controls two things when it ends Enterprise Frontier Safeguards (EFS) for one of them. The first is the workspace that the customer's requests pass through. The second is the eligibility mark on the customer's user profile, shown in the Claude Console as **EFS eligible**.

Traffic comes first. The platform begins sending the customer's requests through the workspace without EFS, and those requests still carry the customer's user profile ID. The destination differs for a customer who is moving to zero data retention (ZDR): their requests go to the workspace for ZDR traffic, unless the rules for stopping ZDR apply.

Changing the workspace changes how the customer's data is handled. The workspace without EFS has its own settings for storage, retention and Anthropic Human Review, and those are the ones that apply. It makes no use of a bucket or key that the customer holds. A customer-held bucket, along with any key, remains attached to the customer's linked workspace after the requests have gone elsewhere.

The mark comes second, and not every customer loses it. One mark covers both EFS and ZDR, so a platform that plans to serve the customer with ZDR leaves the mark in place and does nothing beyond moving the traffic. For every other customer, the platform removes the mark from the user profile once the traffic has moved. Deleting the user profile removes the mark as well.